**My eval traces show only the parent agent's turns, not the subagents it spawns. Does that matter before I start tuning?**

Yes, fix it first. A hill-climb edits your Claude app and re-runs a fixed eval each round, and in a flow with subagents two things need confirming up front. The parameters you iterate on (model, effort and prompt) must actually reach every subagent, and the traces must capture the subagents' turns. Yours fail the second check, which also leaves you without a view of what those subagents did. The risk is a knob that silently doesn't propagate: you change it, the subagents never receive it, and every round spent on it is a no-op.